Two sister companies share one engineering group: a veterinary clinic chain and a pet-food brand. The group wrote a tool that hands Claude its logins for outside services, and someone proposes reusing it for both businesses. Before any code moves, the lead wants to know who is allowed to call the interface behind it.

That interface is the Claude Tag API, which manages the credentials in a Claude Tag Bundle. A credential is a stored secret plus the hosts that receive it on Claude's requests. Only Claude Enterprise organizations can use the Claude Tag API, so the tool works for a company only if its organization is on Claude Enterprise. The API's status is beta, and its beta header value is `experimental-claude-tag-2026-10-21`. The tool should carry that exact string.